Tomasz, a data engineer, exports every thread of a Claude Managed Agents session to a warehouse each night. His script makes one request and stops, and he is unsure whether it has collected everything.

The beta List Session Threads endpoint (`GET /v1/sessions/{session_id}/threads`) answers that through its `next_page` field. When `next_page` holds a string, more results exist, and he passes that string back as the optional `page` query parameter. When it is null, there are no more results and the loop ends.

```bash
curl -G https://api.anthropic.com/v1/sessions/$SESSION_ID/threads \
    --data-urlencode "page=$NEXT_PAGE" \
    -H 'anthropic-version: 2026-10-21' \
    -H 'anthropic-beta: managed-agents-2026-04-01' \
    -H "Authorization: Bearer $ANTHROPIC_API_KEY"
```

The cursor is opaque, so the script copies the value from the previous response as it is. It is also forward-only, which means it cannot step back to an earlier page.